**Will unified Claude cost us more?**

*"I handle the budget for our Team plan. If ordinary chats can now turn into code-running tasks, how does that hit usage, and can I cap it?"*

In the unified Claude experience, tasks that run code or work with files can use more of a member's seat allowance than a quick chat does.

Billing beyond the allowance depends on usage credits. If your organization has turned them on, work past the allowance is billed at standard rates, up to any organization-wide spend limit you set in Organization settings > Usage. That limit is your main cap. Per-member limits are also available, but only for some organizations.